**Q: My router sends a conversation from Claude Opus 5.6 to another model for a few turns, then back again. What history should each request carry, and is the earlier Opus thinking gone for good?**

Send the complete history on every request, thinking blocks included, whichever model is the target. You don't need per-model filtering: the API drops any thinking block that the receiving model can't read, and you aren't billed for the dropped blocks.

During the detour, the other model works without Claude Opus 5.6's reasoning, since that reasoning doesn't carry over to any other model. It isn't lost, though. When the router returns the conversation to Claude Opus 5.6 with the full history, the model reads its own blocks again.